Before a community-written Claude Code plugin goes on his team's recommended list, Malik, a platform engineer, wants to know what it could do on a developer's machine. He has been searching its files by hand for commands that it might execute.

The `Permissions` section of the `claude plugin details` output gathers this in one place. It lists the tools that the plugin's skills and commands pre-approve, the shell commands that those skills and commands run, and the plugin's hook commands. Malik can load the plugin from disk for a single command and read the section:

```bash
claude --plugin-dir ./my-plugin plugin details formatter
```

Two conditions apply. The `Permissions` section requires Claude Code v2.1.349 or later, and it requires feature-flag fetching. If Malik's output lacks the section, his version and feature-flag fetching are the two things to check.